**Why does `inference_geo` say "not_available" in my Claude usage report?**

*I grouped usage by `inference_geo` and expected `us` or `global` everywhere. Some results say `"not_available"`. Is the data broken?*

Nothing is broken. Claude models released before February 2026, meaning those prior to Claude Opus 4.6 and Claude Sonnet 4.6, lack support for the `inference_geo` request parameter. Their usage therefore reports `"not_available"` for this data residency dimension on `/v1/organizations/usage_report/messages`, the usage endpoint of the legacy Usage and Cost API for Claude Console organizations. The value is also a valid filter, so you can target those older models. Adding a model grouping shows which ones are involved:

```text
inference_geos[]=not_available&group_by[]=model
```

Append that to the query string alongside your date range.